# Worked example: a stolen laptop in a Claude Enterprise organization

Jane Smith reports that her laptop was stolen. An administrator holds an Enterprise Admin API key with `write:members` and calls the beta member sign-out endpoint through the Python SDK, which sends the beta header itself:

```python
client = anthropic.Anthropic()

user = client.beta.organization.users.sign_out("user_01AbCdEfGhIjKlMnOpQrSt")

print(f"id: {user.id}")
```

After the call, Jane has no sign-in sessions left on any browser or device, the laptop included. Her devices that were trusted for sensitive actions have lost that status, and she must register each again.

The administrator then works through what the call left alone.

1. **Local data.** Whatever was already stored on the laptop is still there, because the request deletes nothing from a device. A computer linked to Cowork also remains linked.
2. **API keys.** Keys go on working, and that includes an Admin API key that Jane created. To stop that Enterprise Admin API key, the administrator deletes it under **Keys** on the API settings page in claude.ai (**API** under **Organization settings**). A key missing from that list is deleted on the API keys page of admin.claude.com.
3. **Claude Code in the cloud.** Jane's cloud sessions continue, whether on Anthropic's infrastructure or in a self-hosted environment, although work under way or starting soon may fail. Her routines triggered by a schedule or by GitHub events still start new sessions.
4. **A sign-in under way.** One can finish during the request or as late as 5 minutes afterward. The administrator checks the audit log export or Activity Feed and resends if Jane appears signing in after the request. App sign-ins, such as to Claude Code, don't show up there, so if Jane was signing in to one, the request goes out again after 5 minutes.